Some work on a shop page can't be left to the shopper's browser. Ines maintains the StoreConnect site of a furniture maker and needs logic to run on the server around the moment a page is requested, but she doesn't know where such logic goes or at which stage it runs.

StoreConnect handles this with Liquid controller templates, which run server-side logic around a page request. The `storeconnect-controllers` skill in the StoreConnect Agent Skills plugin for Claude is devoted to them. For her question about timing, it covers the before/after/final phases. It also covers the registered controller/action key rule, along with action tags such as `params` and `variables`. Ines gets the skill as part of the plugin, which is listed in the Claude marketplace for building, reviewing and operating StoreConnect storefronts and point of sale (POS).